UI tasks are mainly perceptual rather than deeply logical, Anthropic argued, so additional reasoning budget tends to go unused or cause overthinking. Its testing of Claude 4.6 models on computer use found that one effort level added output token cost with no accuracy gain over high. On that basis, the computer and browser use best practices article of May 13, 2026 advised against max effort for those models, with the warning that the advice will change as models evolve.